**Same prompt, two executors, different advisor call rates**

*I ran one bare system prompt on an Opus executor and on Claude Haiku 4.5. Should I expect them to use the advisor equally?*

Expect a difference. The Claude API's advisor tool (beta) lets the executor, the model doing the task, consult a higher-intelligence advisor model mid-generation, and its built-in description nudges the executor on when to call. Opus executors typically respond by calling at an appropriate rate with no additional prompting. Claude Haiku 4.5 applies the same default guidance conservatively. For research and lookup jobs, that low call rate is appropriate. For coding jobs it gives up quality, because an early consult there is reliably worth its cost. Haiku 4.5 on coding work is therefore the combination that most clearly needs system prompt steering.